**Chat and session tags in Claude Enterprise**

Chat and session tags are labels for work that happens outside claude.ai projects. They apply to chats, to Claude Code sessions and to Cowork sessions. A tag has a key and a value, such as `cost_code` set to `CC-4410`. A Usage and Cost Analytics API report can count the work that these tags label along with project usage, so one report shows usage and cost by tag across projects, chats and sessions. Reports of this kind are in beta for eligible Claude Enterprise organizations.